**Q: How are the legends set up in the eval-audit-and-sweep skill's charts, and how does the matplotlib example show two at once?**

Each sweep plot in Anthropic's eval-audit-and-sweep skill carries two legends. The series legend has one entry per model x thinking combination and is titled "dashed = thinking on", because the skill considers that the only non-obvious encoding. The second is a small grey legend that shows which marker size means which effort level. In the example skeleton, which is meant to be adapted, the first legend is stored as `leg1` and kept with `ax.add_artist(leg1)`. The effort legend is then built from `plt.Line2D` handles, one for each level in `EFFORT_SIZE`:

```python
EFFORT_SIZE = {"low": 7, "medium": 11, "high": 16}

leg1 = ax.legend(loc="lower right", title="dashed = thinking on")
ax.add_artist(leg1)
ax.legend(handles=[plt.Line2D([], [], marker="o", color="grey", ls="",
                              markersize=EFFORT_SIZE[e], label=f"effort = {e}")
                   for e in EFFORT_SIZE], loc="center left")
```